**`CLAUDE_CODE_GZIP_REQUEST_BODIES`**

`CLAUDE_CODE_GZIP_REQUEST_BODIES` is a Claude Code environment variable that, when set to `0`, turns off gzip compression of large requests to api.anthropic.com. It matters because Claude Code 2.1.300 (October 14, 2026) changed those large requests to use gzip even when telemetry is disabled. Disabling telemetry is therefore not a way to avoid the compression.

```bash
export CLAUDE_CODE_GZIP_REQUEST_BODIES=0
```